# Rolling Out Claude Code Action: Before, During and After a Run

The FAQ for Claude Code Action, Anthropic's GitHub Action for running Claude Code on pull requests and issues, includes advice that can be arranged across the life of a deployment.

**Before important pull requests.** Try the action in a separate branch first. The FAQ recommends this kind of testing before the action is used on PRs that matter. On an open PR, Claude pushes directly to the existing PR branch.

**While it is in use.** Keep an eye on how many tokens Claude consumes. The FAQ lists token monitoring as a best practice so that usage does not run into API limits. To see what Claude did in a particular run, the GitHub Action log for that run contains the full execution trace.

**Before merging.** Read Claude's changes carefully. The FAQ places this review ahead of the merge, as the last of its six practices.

**When something goes wrong.** The FAQ answers many common problems, from OIDC errors to comments that do not appear as claude[bot]. For anything it does not cover, it names two places to look, in this order:

1. The GitHub Issues of the repository, at https://github.com/anthropics/claude-code-action/issues
2. The example workflows, at https://github.com/anthropics/claude-code-action#examples